`RetryableException`, in the `Anthropic\Core\Exceptions` namespace, lets middleware ask the Anthropic PHP SDK for another attempt. Middleware is your code around each HTTP request, and it runs inside the SDK's retry loop: once per HTTP attempt rather than once per method call, and again on every retry. Exceptions thrown there usually reach the calling code unchanged. This one makes the SDK retry the attempt, and when no retries are left the SDK throws it unchanged. The other special case is a PSR-18 `ClientExceptionInterface`, which surfaces as `APIConnectionException`.